**When the policy a client receives differs from the one configured**

Turning off TLS validation, or intercepting or redirecting a client's connection, can change the configuration that arrives at a Claude Code installation, so the user may end up with values the organization's Owner never entered. The exposure belongs to server-managed settings, the Teams and Enterprise feature in which Claude Code fetches policy from Anthropic's servers at startup and refreshes it hourly during the session.